An assumption of 30-50%, not 100%, governs the estimate of FTE-hours (full-time-equivalent hours) saved per week by an AI opportunity at a portfolio company. The figure goes into a single-line summary alongside what the opportunity replaces and whether it is a buy-off-the-shelf option or requires a light build. Claude writes one such line per leverage point when following `ai-readiness`, a private-equity skill in Anthropic's anthropics/financial-services repository.